**Q: Which products do Claude Enterprise project tags miss?**

Anthropic names four in its November 6, 2026 announcement: Claude Code on the web, Claude in Slack, Claude in Chrome, and the Claude API. It introduces them with "including," so the list may not be complete. Project tags are a beta feature that groups project spend by codes such as charge codes or client-matter numbers, and usage of those four products isn't covered by them. On the covered side are chat and Cowork in a project, along with Claude Code in the terminal or on desktop once the project ID is added to `settings.json` as `attributionProject`.